A cost engineer distrusts any check that reports only a pass, because she cannot see what was compared. When the Claude for Manufacturing plugin's rfq-to-quote skill reaches Gate 3, where an estimator reviews the internal model of the customer's part, Claude shows the model's read-back against the hand calculation with both numbers displayed. The example wording in the skill is: "volume 1.6858 in³ (model) against 1.6858 in³ (hand calc from the drawing)". Claude is never to report only the word "matches". Here the engineer would see the volume read back from the model next to the volume worked out by hand from the drawing, and she can compare the two figures herself before she confirms or corrects the estimate that hours are derived from.